`-extfile` is the OpenSSL flag that attaches extensions when signing the server certificate for a manually provisioned MCP tunnel (Claude Platform, research preview). It works on OpenSSL 1.1.x, unlike `-copy_extensions`, which exists only in 3.0 and later. The first command below creates an RSA 2048 key and CSR, and the second signs the CSR with the CA for 90 days, reading extensions from `data/tls.ext`.

```bash
openssl req -newkey rsa:2048 -nodes \
  -keyout data/tls.key -out /tmp/server.csr \
  -subj "/CN=${TUNNEL_DOMAIN}"
openssl x509 -req -in /tmp/server.csr \
  -CA data/ca.crt -CAkey data/ca.key -CAcreateserial \
  -out data/tls.crt -days 90 \
  -extfile data/tls.ext
```